The team behind a log-analysis agent has one shared function that builds every Claude API request, and it always attaches a `context_management` setting. Now they want to trigger a summary of the conversation at a moment they choose, such as when an investigation phase ends.

On-demand compaction (beta `compact-2026-09-04`) does that: a request with the `compaction` field returns a signed `compaction` block summarizing the messages it carried. The shared builder needs a change first, because `compaction` and `context_management` must not go in the same request. For the summarizing call, remove one before adding the other. In Python, with `body` as the request dictionary:

```python
body.pop("context_management", None)
body["compaction"] = {"type": "summarize"}
```

That call goes out with the `compact-2026-09-04` beta header, under the conversation's model and its `system`, `tools` and `thinking` settings.